**Nesting order of `OutputConfig` and `JSONOutputFormat` in PHP**

*I never remember which one wraps which. Claude PHP SDK, schema already sitting in an array.*

Work from the inside out. The schema is an ordinary associative array, `JSONOutputFormat::with(schema: ...)` holds it, and `OutputConfig::with(format: ...)` holds the format. The result goes to the `outputConfig:` argument of `$client->messages->create()`, which turns on structured outputs so that Claude's reply follows the schema. Both classes live in the `Anthropic\Messages` namespace.

```php
use Anthropic\Messages\OutputConfig;
use Anthropic\Messages\JSONOutputFormat;

// among the arguments to $client->messages->create():
outputConfig: OutputConfig::with(format: JSONOutputFormat::with(schema: [
    'type' => 'object',
    'properties' => ['sku' => ['type' => 'string']],
    'required' => ['sku'],
    'additionalProperties' => false,
])),
```

Set `'additionalProperties' => false` on every object, and strip unsupported schema features first, since they return a 400 error.